**How the `auto` permission policy reads intent in a Managed Agents multiagent session**

In Claude Managed Agents (beta, header `managed-agents-2026-04-01`), a multiagent session has a coordinator agent on the primary thread and subagents that each run in their own thread, an event stream with a separate conversation history. When a tool runs under the `auto` permission policy, the server can decide whether a call goes ahead, and it treats only a narrow set of text as the client's intent.

Two inputs qualify, and both are sent by the client on the primary thread. One is the text of `user.message` events. The other is the description carried by a `user.define_outcome` event.

Content inside a subagent's thread never qualifies. The client posts no messages in those threads, and the instructions that the coordinator writes to a subagent are not counted as the client speaking.

Failing to count as intent does not make text invisible. The server is still able to read other text in the session, and what it reads can sway a permission decision. That influence can run in the permissive direction, toward allowing a call.

Denials have their own visibility rule. A subagent call that pauses for approval, such as an `auto` call with no determination, is cross-posted to the primary thread so that the client can answer it. A call that the server denies under `auto` is not cross-posted. The tool-use event and its error tool result show up only on that subagent's own thread stream, and the subagent continues running. A client that watches only the session stream therefore sees the calls awaiting its approval but not the subagent calls that the server refused.